A music-theory teacher bot gives long replies full of chord examples. Its developer decides when to summarize by reading only the input token count of the last call, and the next request keeps turning out bigger than expected.

A background compaction loop on the Claude API (beta, header `compact-2026-09-04`), which requests a summary while the chat continues, adds the reply's tokens too, since the next request sends that reply. In Python:

```python
conversation_tokens = response.usage.input_tokens + response.usage.output_tokens
if conversation_tokens > COMPACT_AT_TOKENS and pending is None:
    sent = len(history)  # then start the compaction request
```

`COMPACT_AT_TOKENS` is the app's own threshold, set near its real input budget while leaving context window room for turns that arrive before the swap. `pending` holds the running compaction request, if any. Size alone isn't enough to trigger compaction: the check also requires that no compaction request is pending.